A team that wants its Claude Platform workspaces and agents defined as code can manage them declaratively with Terraform. Anthropic publishes an official provider for this purpose, named `anthropics/anthropic`. Resource management of this kind is a separate category of tooling from the client SDKs, which are general-purpose clients for the Claude Messages API.